Just after adding a batch of prospects to an Apollo.io campaign, a nonprofit's sponsorship coordinator spots two problems. One person is already a donor and should come out. Another is on leave until next month and should wait.

The `sequence-load` skill in the Apollo plugin for Claude Code and Cowork ends by offering four next actions, and two of them fit his situation:

1. Load more: find and add another batch of leads.
2. Review sequence: show the sequence details and all enrolled contacts.
3. Remove a contact: use `mcp__claude_ai_Apollo_MCP__apollo_emailer_campaigns_remove_or_stop_contact_ids` to remove specific contacts.
4. Pause a contact: re-add the person with `status: "paused"` and an `auto_unpause_at` date.

For the donor, he picks the third option. For the person on leave, he picks the fourth and supplies a date after her return. The second option lets him check the enrolled list afterward.